**When a custom role blocks skill sharing in Claude**

An owner may have turned on a sharing toggle for skills while a particular member still sees no way to share one. If the Claude organization uses custom roles, that member's role has its own requirement to meet. The organization owner is the person to ask when the share option is absent. The role setting that has to be enabled is the capability named Share skills with groups.